Early removal means taking the first install off a Claude Enterprise MCP tunnel before the second one is set up in a certificate option change. It applies only when all three of these are true:

- The second install needs a certificate authority (CA) that isn't on the tunnel yet.
- Another install uses the tunnel's second CA.
- No other install, except added hosts, shares the first install's CA.

If even one is false, skip the step.